**How to register social studies content in `lesson.json`**

At Step 5 (Output) of Anthropic's `k12-lesson-plan-creation` skill, from the repository anthropics/k12-teacher-skills, Claude writes lesson content into the `shared` object of `lesson.json`. The lesson's documents then pull entries from `shared` by key. For social studies the skill prescribes these entries.

1. Set `shared.subject` to `"Social Studies"`.
2. Put the standard, verbatim, in `shared.standard_code` and `shared.standard_text`.
3. Write `shared.supporting_question`, the narrower question this single lesson investigates, as one sentence addressed to students.
4. Give each source its own key, `shared.source_a` and `shared.source_b`. Each holds a `source_card` block with title, author, date, origin and excerpt. Reproduce a public-domain excerpt, sized to the analysis, when the source is pre-1929 or government text. An image, political cartoon, photograph or copyrighted text cannot be reproduced, so it is named in the lesson plan (title, citation, where to find it) and left off the student page.
5. Store each one-sentence "Why this source" line under a teacher-only key such as `shared.source_a_rationale`, which keeps it from rendering for students. The Background-Knowledge Builder, the source-pairing rationale and the "Why chosen / Where to find it" notes likewise belong only in the `lesson_plan` document.
6. Add 2–3 guided analysis questions as `shared.q1` to `shared.q3`. Name "Source A", "Source B" or "both sources" in every one, since "this source" gives a student holding two sources nothing to act on.
7. Register `shared.exit_ticket`. After pulling it into the lesson plan, place the three sort entries (standard labels, explicit criteria) there as a `cards` block.
8. Fill `shared.vocabulary`, `shared.misconceptions` and `shared.look_fors` according to the schema in `references/lesson-json.md`.

Steps 6 and 7 use these shapes, in that order:

```
{student: <question>}
{student: <exit-ticket prompt>, teacher?: <collection note>}
```